**`stop_reason: "refusal"` with server-side fallbacks (Claude API)**

The `stop_reason` field of a Claude API response says why generation ended. When a request carries the beta server-side `fallbacks` parameter, the API re-runs a request declined on policy grounds on a fallback model inside the same call. In that setup, `stop_reason: "refusal"` on the final response means the whole chain refused: the requested model, such as `claude-fable-5-2`, declined, and so did the fallback models. In the Python SDK, the `stop_details` object describes the refusal:

```python
if response.stop_reason == "refusal" and response.stop_details:
    print(f"Category: {response.stop_details.category}")
    print(f"Explanation: {response.stop_details.explanation}")
```